**Q: I want a daily rollup of commits and issues from Claude. It'll show up as a GitHub comment each morning, yes?**

No, a scheduled run of the Claude Code GitHub Action doesn't post a comment on its own. You read the rollup in that run's log. This workflow produces it:

```yaml
name: Daily report
on:
  schedule:
    - cron: "0 9 * * *"
  workflow_dispatch:
jobs:
  report:
    runs-on: ubuntu-latest
    permissions:
      contents: read
      issues: read
      id-token: write
    steps:
      - uses: anthropics/claude-code-action@v1
        with:
          anthropic_api_key: ${{ secrets.ANTHROPIC_API_KEY }}
          prompt: "Generate a summary of yesterday's commits and open issues"
          claude_args: |
            --allowedTools "mcp__github__list_commits,mcp__github__list_issues"
```

The cron trigger fires at 9:00 UTC and the action runs your `prompt`. The optional `workflow_dispatch` trigger lets you start the report manually from the Actions tab.